Async tools, the Messages API feature that lets Claude keep working while a slow tool runs, are stable on the Claude API, Amazon Bedrock, Claude Platform on AWS, Microsoft Foundry, and Claude Models on Google Cloud in both its Anthropic managed and Google managed forms. They are also stable on Amazon Bedrock (bedrock-runtime), with two limits: they work through InvokeModel only, not Converse, and they aren't available in AWS GovCloud. The supported models vary by platform.